No beta header is needed to send a system message partway through a conversation with Claude Opus 4.8, Claude Fable 5, or Claude Mythos 5. As of July 15, 2026, this works through the Claude API, through Claude in Amazon Bedrock, and through Claude Models on Google Cloud (Google managed). The feature goes by the name mid-conversation system messages.